**`disableAutoUpdates` in Claude Desktop**

`disableAutoUpdates`, set to `true`, holds Claude Desktop updates, which is useful when SSH hosts have a preinstalled remote server and Claude Code. Claude Desktop then fetches no updates, security fixes included, until you distribute new releases yourself. Put every other app-behavior key your devices use, such as a proxy key or `claudeCodeProcessWrapperEnabled`, in the same profile or policy. If you use a bootstrap server or the Enterprise Admin Console, set `disableAutoUpdates` there too.